# Specificity in Prompts for Claude

Among the most effective ways to improve what Claude produces is to say precisely what is wanted. A prompt can leave every choice to the model's interpretation, or it can supply clear guidelines or steps that steer Claude toward a particular kind of output. Claude Academy's Claude with Amazon Bedrock course teaches the second habit under the name "being specific."

## What an open request leaves undecided

Consider the request "write a short story about a character who discovers a hidden talent." Nothing in it fixes the length, so Claude might return 200 words or 2,000. The size of the cast is also open: the story could follow one character or introduce five. Its structure could differ wildly from one response to another. Each of these stories answers the request, yet the person asking probably had only some of them in mind. Adding specific guidelines narrows the range so that the result fits the person's needs much more closely.

## Two ways to add detail

A prompt becomes specific through one of two main approaches.

**Quality guidelines** are a list of qualities that the finished output should have. They govern what the output looks like.

**Process steps** are specific steps for the model to follow while working. They govern how Claude arrives at the output.

The distinction is between the product and the route to it. A line that limits the word count describes the product, whereas a line that tells Claude to brainstorm options before choosing one describes the route. Choosing one approach does not exclude the other, and professional applications often place both in the same prompt.